**Will Homebrew fix a `dyld` error when installing Claude Code?**

It won't. When a Claude Code install on an older Mac ends in `dyld: cannot load`, `dyld: Symbol not found`, or `Abort trap: 6`, trying Homebrew or another install method brings down the very same binary, so the error remains. Check the operating system version instead, under About This Mac in the Apple menu. If it falls below the minimum, updating macOS is the solution. The version Claude Code requires is macOS 13.0 or later.